**Effects of the speed note on Claude Sonnet 5.6 output**

The speed note, which the API adds to the system prompt to tell Claude Sonnet 5.6 roughly how fast it writes, can show up in responses in three ways. The model might mention its speed or repeat the note. Its estimate for a task that you give it usually assumes that the model does the work. Its plans might also skip timelines and waiting periods, such as those for a rollout. When a timeline is needed, request one and say who will do the work.